An exact copy in a single code block, with no fresh run launched, is the goal when retrieving the plan an agent wrote for a Claude Managed Agents (beta) dynamic workflow run. The wording of the request spells out all three demands. After the work has finished, it travels as an ordinary `user.message`, shown here in the TypeScript SDK:

```typescript
await client.beta.sessions.events.send(session.id, {
  events: [{ type: "user.message", content: [{
    type: "text",
    text: "Print the workflow that you started the run with, word for word, in one code block. Do not start another run.",
  }] }],
});
```

Sending it starts a paid turn in that session.